Moving through multiple screens and checking accounts one by one is the kind of work that advisors can replace with plain-language questions, according to the Claude marketplace listing for the Schwab Advisor Services connector. The listing names three things that become easier when Schwab Advisor Center® information is connected to Claude: finding answers, getting ready for conversations with clients, and keeping up with business activity. It says the result is less time searching and more time for advice, client relationships and growing the practice.